A dedicated group is how Claude Enterprise holds a tighter permission boundary. The restricted members go into their own group with its own role and stay out of the broad group carrying the sensitive permission. For example, payments engineers sit in a `payments-eng` group instead of a broad Engineering group. In both groups, they would inherit Engineering's connector access through the union rule, which gives members everything any of their groups grants.